**My manager wants a line item for Claude Mythos batches next quarter. What do I put for cost, and is there any paperwork first?**

For the Message Batches API, budget $4 input and $20 output per MTok (million tokens) on Claude Mythos 5.2. Claude Mythos 5.1 and Claude Mythos 5 both run $5 input and $25 output per MTok.

There is a step to finish first. All three models have limited availability and are open only to organizations verified through one of Anthropic's verification programs, such as the [Cyber Verification Program](https://support.claude.com/articles/14604842). To request access, your organization applies to the program that covers its use case. Until it has been verified, those models aren't available to it, so make the line item conditional on that.